**I assume auto mode in Claude Code reviews a subagent before it starts, so blocked actions can't slip through that way. Is that accurate?**

Yes, since Claude Code 2.1.178. That release improved auto mode so that its classifier evaluates subagent spawns before launch. The change closed a real gap: in earlier versions, a subagent could request a blocked action without review. From 2.1.178 onward, the check happens on the spawn itself, ahead of the subagent starting its work.